A conference organizer is assembling a panel on safe AI in medicine and wants a speaker who understands both patient care and risky software. She needs a short, accurate biography for one candidate, a startup founder.

Justin Norden, MD, is a physician and computer scientist who founded Qualified Health. According to Anthropic's case study, he started the company to help health systems deploy AI safely and at scale across clinical and administrative operations, so that clinicians can find and treat patients who would otherwise fall through the cracks. His previous company focused on algorithm safety and trust in high-risk environments before being acquired for autonomous vehicle applications. That background shaped Qualified Health's approach, which is to build the infrastructure needed to monitor, validate and govern AI performance in high-risk healthcare settings. Qualified Health built its platform with Claude Sonnet 4.5.